`slack` identifies which Slack workspace and channel an `anthropic_beta_claude_tag_slack_channel` resource covers, using Slack's own IDs. New values there make Terraform replace the resource, with consequences on both sides. The old channel is removed from Claude Tag for good. The new channel, if it's already set up, is handled like any first apply: whichever of `enabled`, `instructions`, `model`, `environment_id` and `guest_policy` you omit gets cleared. The plan fails while `deletion_protection` is `true`. Claude Tag's API is in beta and for Claude Enterprise organizations only.